**Q: Which languages get an official Claude SDK, and is observability only in the popular ones?**

Eight languages have an official Anthropic client SDK: Python, TypeScript, C#, Go, Java, PHP, Ruby, and Rust. The Rust SDK is in beta. Tracing is not reserved for a subset, since every one of the eight has built-in support for OpenTelemetry tracing. Streaming, retries, and error handling are likewise built in across the whole set. Each SDK also offers type safety and an interface that is idiomatic for its language. A PHP or Ruby service calling the Claude API therefore gets the same list of built-in capabilities as a Python or TypeScript one.